Switching platforms won't turn up a non-beta way to stream status lines during Claude's reasoning. Whether traffic goes through Microsoft Foundry, either variant of Claude Models on Google Cloud, Claude Platform on AWS, Amazon Bedrock, Bedrock's `bedrock-runtime` endpoint or the Claude API itself, the listing reads "Beta" and the sole supporting API is the Messages API. The feature in question is thinking titles, enabled by the `thinking-display-titles-2026-12-01` header with `thinking.display` set to `"titles"` on a streamed request.